Up to 24 hours after it was last used: that is how long the Claude API may keep a tool's JSON Schema in its cache when the schema is being enforced on Claude's tool inputs. The caching is temporary and covers the schema, which is held separately from message content. It comes with strict tool use, the mode that a tool definition opts into through `strict: true`.